# Decision guide: departing from the Claude Security Bedrock sample

The Claude Security plugin's GitHub Action scans code for vulnerabilities in CI. Its Amazon Bedrock sample signs in with an `aws-actions/configure-aws-credentials@v4` step that assumes an IAM role, and it names models through the `default_sonnet_model` and `default_opus_model` inputs. Three choices lead away from that sample.

**Do you want to sign in by assuming a role, or with a key?**
The role needs no further decision, since the sample already uses it. As an alternative, a Bedrock API key with an expiry can take the place of the sign-in step. Store the key as a secret, set `AWS_BEARER_TOKEN_BEDROCK` in `env:` from that secret, and give the action its `aws_region` input.

**Do your models sit behind application inference profiles?**
If so, each profile's ARN goes in two places: the role's IAM policy and the input line for the model it serves. You must also set `model: opus`. The `model` input chooses which model runs the scan, and an ARN placed in `model` alone is refused.

**Are you changing `timeout-minutes`?**
Adjust `role-duration-seconds` on the sign-in step to match the new timeout, and keep the IAM role's maximum session duration at least as long. Two behaviors explain the rule. A scan that runs past `role-duration-seconds` fails. A job that ends sooner does not shorten the window either, because its temporary AWS credentials stay valid for the full period.